**Bad input to a background tool in a Claude async tool loop**

*Claude calls my slow `run_tests` tool and `package` is missing or isn't a string. Start the job anyway and let it fail later?*

Don't start it. In an async tool loop, where your code calls the Messages API directly and runs slow tools in the background, check the input first. When it's missing or invalid, answer with a `tool_result` block that has `"status": "failed"` and content naming the problem. In Python, this check sits inside the function that would start the work and receives the call's `tool_use_id` and `tool_input`:

```python
package = tool_input.get("package")
if not isinstance(package, str):
    return {
        "type": "tool_result",
        "tool_use_id": tool_use_id,
        "content": "Missing input: package",
        "status": "failed",
    }
```

The early return means that no background work gets submitted for that call.